Claude Code (local mode) and Claude Cowork (local mode) are the two things that Anthropic's business associate agreement (BAA) coverage for local tools applies to on HIPAA-ready Claude Enterprise plans, subject to the conditions Anthropic sets out. Anthropic also lists what falls outside it. Cloud sessions, IDE extensions, beta features, connectors, MCP servers, plugins, and skills aren't covered.